While reviewing a teammate's pull request at a travel agency, Hannah notices that the request fetching detail on a call was left untouched. Her teammate assumed it was already current because its address contains the word "history". She wants to check before approving.

The request does have a successor. The Zoom plugin, a partner-built Claude plugin in the anthropics/knowledge-work-plugins repository, lists it in the Zoom Phone API migration map of its phone skill:

```
GET /phone/call_history_detail/{callHistoryId} -> GET /phone/call_element/{call_element_id}
```

Two things change. The path segment `call_history_detail` becomes `call_element`, and the path parameter `callHistoryId` becomes `call_element_id`. The other two entries in the map move `call_logs` endpoints to `call_history`, but this one moves to `call_element`. Hannah asks her teammate to update both the path and the identifier passed into it.